**Do I really need to pin models if I run Claude Code through Microsoft Foundry? I assumed `sonnet` just meant the latest Sonnet.**

That assumption doesn't hold on Microsoft Foundry. If you leave models unpinned, aliases such as `sonnet` and `opus` resolve to a default that is built into Claude Code for Microsoft Foundry. The built-in default can trail the newest release, and it may not be available in your account yet.

Pin a specific model version for every deployment. Pinning means setting a model variable to the name of one of your Azure deployments, so the alias points at something you actually have:

```bash
export ANTHROPIC_DEFAULT_SONNET_MODEL='claude-sonnet-5'
```

That example assumes a deployment named `claude-sonnet-5`. If Claude Code is going out to multiple users, do the pinning before the rollout.